**Our platform team wants the Claude Desktop settings in version control instead of clicking through the admin console. Is that possible?**

Yes. The configuration that you edit in the Enterprise Admin Console for a Claude Desktop deployment is also exposed through the Admin API as a single JSON document. Since it is one document, you can save it to a file, keep that file in version control, and have a pipeline apply it. Reads and writes both use `https://api.anthropic.com/v1/organizations/desktop_config` and authenticate with an Admin API key, which the organization's Primary Owner creates. A write replaces the entire document, so your pipeline has to send all of `config`, `status`, and `group_settings` every time, including the parts that didn't change.